One well-orchestrated page load, with reveals staggered through `animation-delay`, delights more than micro-interactions scattered across a page. That claim is Anthropic's reason for telling Claude to concentrate on high-impact moments when it animates a frontend. Claude is still asked to use animations for effects and micro-interactions, to prefer CSS-only solutions when writing HTML, and to use the Motion library for React when it is available. The advice is the motion item of the `<frontend_aesthetics>` prompt from the November 12, 2025 article "Improving frontend design through Skills."